**`repository_renamed` from the Claude Tag API. How do I find the right name without digging through GitHub?**

The error response already has it. Read `error.details.current_names`, which gives the entry to send.

The Claude Tag API (beta, Claude Enterprise only) returns `repository_renamed` with status `400` when an entry that your update adds to a Bundle's repository list is the former name of a renamed repository. An entry counts as added if it isn't in the same list in a current read. The message is:

```text
an entry is a repository's former name; `details.current_names` gives the entry to send
```

Swap the old name for the one in `error.details.current_names`, then send the list again.